**The plan fails after you retitle a skill in Terraform**

A failed plan following a skill's new title or name comes from a replacement that deletion protection blocks. The Anthropic Terraform provider replaces the skill for these edits, and all versions of the old skill are deleted as a result. The edits that trigger it on an `anthropic_skill` resource are changes to `display_name` and to the `name` in `SKILL.md`. If losing the versions is acceptable, set `deletion_protection = false` and apply that before making either change.